**Testing whether deletion is blocked in Claude for Outlook**

Asking Claude to delete a test email, once the updated manifest has arrived in Outlook, shows whether an administrator's change took hold. The expected reply is that deleting has been turned off by an administrator. Archiving, filing, flagging, and drafting continue to work through Claude, and people keep the ability to remove messages on their own in Outlook. This behavior is the result of listing `mail.delete` among the disabled features of the Claude for Outlook add-in.